Two Claude API requests with an identical opening can be handled differently. The first finds nothing stored for its prefix, so the whole prompt is processed and the prefix enters the cache when the response starts. The second, sent soon after, matches that recent entry up to the cache breakpoint (the point where the cached prefix ends) and uses the stored version, saving time and money. This check-then-reuse-or-store sequence is how prompt caching works on requests that enable it.